The `stop` event in the hookify plugin for Claude Code, published in Anthropic's claude-plugins-official repository, matches when the agent wants to stop and is used for completion checks. The pattern-writing tips in the `/hookify` command file list no sample regex for it, unlike the `bash` and `file` events. The advice for `stop` rules is to check for missing steps by looking at the transcript or at completion criteria.